The office manager of a growing design studio has no written record of where staff live and work. She needs to know what to gather before setting up the employment-legal plugin from Anthropic's claude-for-legal repository.

When a user shares no jurisdiction document, the plugin's cold-start interview collects the same information through four questions:

- Which US states have at least one employee? The interview wants all of them, so a state with a single worker counts.
- Which countries outside the US have employees?
- Is the company remote-first or office-based?
- Which state has the most employees?

The last answer has a specific use. The state with the most employees becomes the default jurisdiction, applied when a question does not specify one. If she later asks something without naming a state, that default is the one used.